A data engineer runs Claude Code in the terminal on Bedrock, with an MCP server that starts long warehouse exports. She wonders whether Claude can move on while an export runs, given that her setup fetches no feature flags.

MCP tasks fit this. When an MCP server runs a tool call as a task, Claude Code moves it to the background right away and tells Claude the result when it finishes. Claude Code 2.1.319 (November 6, 2026) made MCP tasks work in the terminal without feature-flag fetching, which covers Bedrock, Vertex, Foundry, LLM gateways and sessions with `DISABLE_TELEMETRY`.

Should she want MCP tasks off altogether, she sets:

```bash
export CLAUDE_CODE_DISABLE_MCP_TASKS=1
```

A different variable, `CLAUDE_CODE_DISABLE_MCP_TASK_BACKGROUND`, makes Claude Code wait for the task inside its tool call instead of backgrounding it right away.